**Q: Aren't /campaign-report and /weekly-digest in the ActiveCampaign plugin for Claude basically the same report?**

They differ in scope. The first command is limited to email campaigns:

```
/campaign-report
```

It generates a performance report for recent email campaigns, with metrics, trends and recommendations. The second command is broader:

```
/weekly-digest
```

It generates a weekly marketing digest that summarizes activity across four areas: campaigns, automations, contacts and deals. Someone who wants detail on how recent sends performed would use /campaign-report, while someone who wants a weekly overview that also takes in automations, contacts and deals would use /weekly-digest.